**How admin role and hierarchy changes of a parent organization are logged**

Granting or changing a user's parent-organization admin role appears in Anthropic's Compliance API activity feed as `parent_organization_member_updated`, and taking that role away appears as `parent_organization_member_removed`. When an organization is attached to a parent, the type is `parent_organization_child_attached`, and when it is detached from its parent, the type is `parent_organization_child_detached`. An update to the parent's settings is logged as `parent_organization_settings_updated`.

```
GET /v1/compliance/activities?activity_types[]=parent_organization_member_updated
```